Resources on Claude Platform can end up different from what your Terraform configuration describes when people change them by some other route. With Anthropic's Terraform provider, `anthropics/anthropic`, the way to notice is to run `terraform plan` at regular intervals, for example from a scheduled job, and to pair it with a scheduled `terraform plan -refresh-only`. The name for the mismatch that these runs catch is drift.